`servers` in `config/tunnel-client.yaml` lists names that each need a matching route in `config/mcp-proxy.yaml` on a Docker Compose install of a Claude Enterprise MCP tunnel. If the proxy logs `no route for host`, go through the names under `servers`, add a route to `config/mcp-proxy.yaml` for each one that lacks it, and then apply the change.